**Q: Somewhere between people seeing our ads and sales closing a deal, we're losing them, and I can't tell where. Can the Windsor.ai for CRM & Pipeline plugin show each step?**

The plugin's `/full-funnel` command covers that whole path in Claude, from ad impressions to won deals. It shows six steps in order: impressions, clicks, GA4 sessions (sessions recorded in Google Analytics 4), leads, deals and won deals. Between each step it gives the rate, so you can read the rate from clicks to GA4 sessions or from deals to won deals and compare them.